A finance-minded team lead at a software company asks what a full test run of their multi-agent helpdesk will use in tokens. All that has run so far is a trial of two tasks, one cheap and one heavy.

The skill in Anthropic's single-agent-loop-kit calls that trial the probe and turns its measured token counts into an estimate for the baseline run:

```bash
python3 <skill folder>/scripts/estimate.py <flow dir> probe --tasks <n> --reps <r> --heavy <k>
```

The flow dir is the eval's results folder, and `k` is how many tasks are expected to be like the heavy one. Claude then checks in with the range the script printed, not only the likely figure, and says that the estimate rests on two tasks and its count of heavy ones. It needs a yes before running the baseline. The range matters because a probe of one light task, scaled up, can be several times too low.